`/ip-legal:invention-intake`, a skill in Anthropic's claude-for-legal repository, can be run without a disclosure attached. When nothing has been pasted or uploaded, it has Claude ask seven intake questions in one batch, not one at a time:

1. What is the invention?
2. What problem does it solve?
3. How does it differ from what existed before?
4. Who invented it, and when?
5. Has it been publicly disclosed, and if so, when and where?
6. Is it in use or planned?
7. What technology area does it belong to?